Keeping young math learners on track and safe involves several measures in one tutor described in an Anthropic customer case study. Off-topic questions are handled by Claude with retrieval augmented generation (RAG), which steers the conversation back to learning objectives. Soft-skill discussions, also powered by Claude, cover learning mindset, mistakes as a normal part of learning, and goal-setting. Strict safety guardrails designed to protect young users apply throughout these interactions. The tutor is Rori, developed by Rising Academies.